**Q: Halfway through Anthropic's Enterprise Frontier Safeguards form, it asks how I'm applying. I don't see the word "vendor" among the choices. Which one fits us?**

Select **From a platform's link**. The Verification Portal, Anthropic's site for applying to programs, calls your software vendor a platform or partner, so "platform" here means the company whose product you use Claude in, such as a coding assistant or a customer support tool. That option is the right one whenever you reached the Enterprise Frontier Safeguards (EFS) application by opening a link your vendor gave you. The form may not ask the question at all, and in that case you keep following its prompts. EFS is in beta.